Should a custom HTTP setup, such as a proxy, be defined when the client is built, or only for particular Claude API requests? The Anthropic Python SDK supports both. To define it up front, pass a `DefaultHttpxClient` to the constructor's `http_client` argument. To limit it to individual requests, use the client method `with_options()`, which takes an argument of the same name.

```python
from anthropic import Anthropic, DefaultHttpxClient

client = Anthropic()

client.with_options(
    http_client=DefaultHttpxClient(proxy="http://my.test.proxy.example.com")
)
```